Four values are returned for each test ticket when a Claude classifier is under evaluation in Anthropic's Python example: the summary, the intent Claude predicted, whether that prediction was right, and the API call's usage. A prediction is right when it equals the test case's known label once whitespace at both ends is removed, written as `correct = actual_intent.strip() == intent.strip()`. The function that does this accepts the known label as a second argument:

```python
summary, intent, correct, usage = classify_support_request(ticket_contents, actual_intent)
```